**`Federation.Rules.New` and `List` (Anthropic Go SDK, beta)**

`client.Beta.Organization.Federation.Rules.New` creates a federation rule by calling POST /v1/organizations/federation_rules. The method takes `anthropic.BetaOrganizationFederationRuleNewParams` and returns `*anthropic.BetaFederationRule`. Its counterpart `List`, also a beta method in the Anthropic Go SDK, calls GET on the same path with `anthropic.BetaOrganizationFederationRuleListParams` and returns a page of the organization's rules as `*pagination.PageCursor[anthropic.BetaFederationRule]`.

```go
client.Beta.Organization.Federation.Rules.New(ctx context.Context, params anthropic.BetaOrganizationFederationRuleNewParams) (*anthropic.BetaFederationRule, error)
client.Beta.Organization.Federation.Rules.List(ctx context.Context, params anthropic.BetaOrganizationFederationRuleListParams) (*pagination.PageCursor[anthropic.BetaFederationRule], error)
```